**Replaying a conversation that contains documents (Claude API `2026-10-21`)**

Suppose an application rebuilds a conversation history and sends it back to Claude. A turn in which Claude returned a web fetch tool result with a document nested inside it can be replayed as it is. A document that the application itself attached at the top level of an assistant turn cannot: API version `2026-10-21` answers with a 400 error. The fix is to move that `document` block out of the `assistant` message and send it in a `user` message.